Anthropic learns which proxy version and which tunnel client version an organization is running on a Claude Enterprise MCP tunnel, and, for Helm deployments, which chart version. It also receives the tunnel ID and the route names that the organization chose, `docs` being one example. The component that reports all of this is the tunnel client, and it does so at the time it connects.